Read-only Cloud Storage access for a Claude Tag Bundle takes a key file, read with `Path` from `pathlib`, plus the host `storage.googleapis.com` and the `devstorage.read_only` scope. The Bundle ID leads the arguments, and `credential.id` afterward holds the new credential's ID. The Python SDK method for this in the Claude Tag API (beta, Claude Enterprise organizations only) is `client.beta.organization.claude_tag.bundles.credentials.create`:

```python
import anthropic
from pathlib import Path

client = anthropic.Anthropic()
credential = client.beta.organization.claude_tag.bundles.credentials.create(
    "capp_011CZkZjLP1cWxj5EtMmdgbq",
    display_name="Cloud Storage reports",
    allowed_hosts=["storage.googleapis.com"],
    auth={
        "type": "gcp_service_account_key",
        "key": Path("service-account-key.json").read_text(),
        "scope": "https://www.googleapis.com/auth/devstorage.read_only",
    },
)
print(credential.id)
```